Zoe, a QA tester, keeps a cheat sheet of one-line commands for Claude Code. One line used to switch on browser control by default. When she types it now, Claude Code points her to a settings panel instead.

Claude Code 2.1.285, dated September 29, 2026, changed how the shortcut treats Claude in Chrome. The two values behave differently:

```text
/config chrome=true
/config chrome=false
```

The first line was changed to direct the user to the /config panel rather than enabling Claude in Chrome by default. The second line still turns Claude in Chrome off when it was on.

Zoe should update her cheat sheet accordingly. To enable Claude in Chrome by default she runs `/config` and works in the panel, and she can keep `/config chrome=false` as her one-line way to switch it off.